**Reading the verdict and changes from a plugin marketplace check**

A workflow that needs to know whether a Claude plugin marketplace check succeeded can read an output named `result`, whose value is `pass` or `fail`. The location of the markdown report comes from `report-path`. Three JSON arrays describe what changed: entry names in `changed-entries`, folder paths in `changed-folders`, and `{name, source, strict}` objects in `changed-external`. These five values are the outputs of the `validate-plugins` composite action in the GitHub repository anthropics/claude-plugins-community.